The Pine Labs One connector, which joins Claude to a merchant's Pine Labs account, secures access through OAuth. Its results are scoped to the signed-in merchant account, so the transactions, settlements and store information that come back to Claude belong to the merchant account that has signed in.